Rafael's pipeline turns red whenever a plugin test scores slightly short of perfect, and his finance lead has also asked him to cap what each test job can spend.

Both controls exist in `claude plugin eval` (Claude Code v2.1.269 or later), which scores a plugin's test cases. `--threshold <0..1>` makes the command exit 1 if any case scores below the value. Its default is `1.0`, which explains the failures on near-perfect scores. `--max-cost-usd <usd>` has no limit by default. Once spend reaches the amount, the command stops before the next run, exits 2, and reports partial results.

```bash
claude plugin eval --threshold 0.8 --max-cost-usd 10
```

With these settings, exit 2 tells Rafael that the run was partial.